A warning about bids has appeared on Kwame's ChatGPT Ads campaign for his bicycle repair chain, and delivery looks low. A friend offers a theory about what the ad system secretly favors, but Kwame would rather not change anything on a hunch.

The bid-strategy-diagnostics skill, one of 19 in the OpenAI Ads Optimizer plugin by Automations.app, assesses delivery and bid warnings. According to the Claude marketplace listing, it does this "using confirmed campaign settings instead of guessing algorithm behavior." The assessment therefore rests on the settings Kwame's campaign actually has, once they are confirmed, and not on speculation like his friend's. Automations.app offers the plugin as independent educational material for OpenAI ChatGPT Ads, without affiliation with or endorsement by OpenAI.